A Claude Desktop SSH remote session that says nothing about hooks may still be running plugins without them. It stays silent, for instance, when `disableAllHooks` or `allowManagedHooksOnly` on the device stops plugin hooks in local sessions too, and some notices show up only once per host. When the session does report missing hooks, its wording is like `A plugin from your organization has hooks that can’t be sent over SSH, so it runs without them on <host>.` or `A plugin from your organization runs without its hooks on <host>` with a reason after it.